Tomás is testing his company's Claude Code rollout before it reaches two hundred engineers. He knows the client keeps a local copy of the organization's policy, and he wonders what happens when a curious engineer opens that copy and changes a line, or simply throws it away.

That copy is the cached file for server-managed settings, the configuration that Claude for Teams and Claude for Enterprise organizations deliver from Anthropic's servers. An edited file can take effect when Claude Code starts. The exception is a set of values that Claude Code holds back until the server has confirmed the payload, so tampering with those doesn't apply them at startup. Deleting the file has a different result: Claude Code behaves the way it does on a first launch.

Tomás should treat the cache as editable on unmanaged devices. With endpoint-managed settings, the operating system can protect the settings file from user modification.